A curriculum writer planning units from telling time through geometry asks which diagrams Claude is set up to draw precisely. The file `rendering/claude-artifact.md`, in the `k12-lesson-plan-creation` skill of Anthropic's anthropics/k12-teacher-skills repository, lists the figures worth drawing with a Python script: coordinate planes, number lines, grid or dot paper, bar and line charts, fraction bars, clock faces, labelled shapes, circles and angles.

Many come in variants. A coordinate plane can be blank or carry a plotted line, points, or a polygon and its reflected image. Clock faces come with or without hands, and charts are blank or filled in. Labelled shapes can show side labels, vertex letters, angle arcs, right-angle marks, and a dashed height or diagonal. A figure outside the list is built from lines, polygons, circles, arcs, dots and text.